Waiting for a full response on each turn is what happens when you iterate the Claude SDK tool runner (beta) without extra settings. An interface that shows progress needs the pieces sooner. Enabling streaming supplies them: the runner still handles the request/response cycle and runs your tools, but each pass through the loop now delivers a stream whose events your code reads one by one. This works in Python, TypeScript, C#, Go, Java and Ruby, though not currently in PHP, and Rust lacks the runner altogether.